**Q: In plain terms, how does the TRES Finance ASC 845 skill decide how much to adjust each received asset in a swap?**

The tres-asc845-swap-reprice-skill, part of the TRES Finance plugin for Claude Code, works on one parent transaction at a time. It calculates the difference between the total fiat value of the outflows (assets surrendered) and the total fiat value of the inflows (assets received). It then distributes that difference across the inflows in proportion to their token amounts, so an inflow with more tokens takes a larger share. This approach preserves the original pricing as a base and makes the minimum adjustment needed. If an outflow is worth $100 and the inflows total $85, only the $15 gap is spread across the inflows.